**Identity and access on a self-hosted Claude Managed Agents server**

Self-hosted Claude Managed Agents is available on request: an organization asks its Anthropic account team for access. Out of the box, the server recognizes a single shared credential, called the server API key.

Single sign-on adds a second way in. A person or a service obtains a token from the organization's OpenID Connect (OIDC) identity provider and presents it in the header `Authorization: Bearer <token>`. Any route that accepts the server API key also accepts such a token. The server reads the groups in the token and assigns the caller one of three roles: `admin`, `developer`, or `user`. The server API key is not retired by this change. It continues to work as an administrator credential.

The role determines reach. An `admin`, like a holder of the server API key, sees and changes every agent, skill, session, vault, and memory store. Administrators also create, change, and delete environments and create their keys. A `developer` or `user` sees and changes only what that caller created, and with environments can do three things: list them, read them, and run sessions in them.

For those two roles, another caller's resource is hidden rather than merely locked. It does not show up in lists, and requesting its ID produces the same answer as requesting an ID that does not exist. Everything made with the server API key before single sign-on was enabled is hidden in the same way. Neither role can share a resource with another caller or with a group.

Token-authenticated traffic is identifiable in the logs. Each such request is logged with `auth=oidc`, the `name` configured for the issuer, and the caller's subject, written as `sub=`.